Registering an Idira Secure Workload Access (SWA) trust domain for Workload Identity Federation with the Claude API takes an issuer URL. That URL is the OIDC discovery address without its trailing `/.well-known/openid-configuration`. To look up the discovery address, query the Secrets Manager API with a Secrets Manager access token in `TOKEN`:

```bash
curl -sS "https://<tenant>.secretsmgr.cyberark.cloud/api/swa/trust-domains/<trust-domain>" \
  -H "Accept: application/x.secretsmgr.v2+json" \
  -H "Authorization: Token token=\"$TOKEN\""
```

Here `<tenant>` is your tenant subdomain and `<trust-domain>` names the trust domain. The response field holding the address is `jwt.discovery_endpoints.oidc_discovery_url`.